**All our Snowflake service accounts use key-pair auth. I assume I can upload a private key for Claude Tag too?**

You can't. The Snowflake connector in Claude Tag doesn't support key-pair authentication. It authenticates with a Snowflake programmatic access token, and the connect form's credential field is labeled "Claude's programmatic access token".

So even if key pairs are your convention for other integrations, generate a programmatic access token for the dedicated, read-only Snowflake user that Claude will use. You do that in Snowsight, Snowflake's web interface, under **Governance & security** and then **Users & roles**. Keep in mind that these tokens expire after 15 days by default, so the credential will need rotating.